**My understanding is that when a skill has to produce something like an API response or a fixed data format, the skill-creator guidance wants an exact template. Have I got that right?**

That is correct. The output-patterns.md reference of the skill-creator skill in anthropics/financial-services recommends a strict template for strict requirements and names API responses and data formats as examples. Its sample uses a firm opening line and states what goes in every section:

```markdown
## Report structure

ALWAYS use this exact template structure:

# [Analysis Title]

## Executive summary
[One-paragraph overview of key findings]

## Key findings
- Finding 1 with supporting data
- Finding 2 with supporting data
- Finding 3 with supporting data

## Recommendations
1. Specific actionable recommendation
2. Specific actionable recommendation
```

The summary is one paragraph, the findings are bullets backed by data, and the recommendations are numbered, specific and actionable.